**I assumed that buying Claude Enterprise through AWS Marketplace gets you a trimmed-down edition. True?**

That assumption is mistaken. Claude Enterprise in AWS Marketplace is the full Claude Enterprise product, according to Anthropic's webinar "Enterprise Transformation with Claude on AWS: Paths to Production". It comes with SSO (single sign-on), admin controls, and native integrations. On the payment side, both seats and usage are billed through AWS. Of the four ways to run Claude on AWS that the webinar covers, this is the one it describes as a product that a company rolls out.